**I created our Claude Team myself, but I can't find any way to move my personal chats into it. Where is it?**

You're probably still signed in to your personal account, where the option doesn't appear. A voluntary migration to a Team or Enterprise organization starts from the organization account, and owning the Team doesn't change that.

Use Claude on the web or Claude Desktop, because the mobile apps can't start a migration. Click your initials or name in the lower left corner and select your organization. Then go to Settings > Account > Close your personal account. Despite the name, this is where a move begins, and nothing closes until you confirm it.